**Moving a deck out of Claude or editing it on a phone**

A deck made in Claude can be sent directly to Google Slides, where it arrives as an editable file. Downloads in PowerPoint or PDF format match the appearance in Claude's editor, Anthropic says. For edits on a phone, the Claude mobile app handles docs, decks, and designs. Anthropic named these improvements on October 8, 2026, when it removed the beta label from Claude Docs, Slides, and Design.